**Since Claude can pull open rates from Campaign Monitor, surely it can tell me which people opened my newsletter?**

It can't. The Campaign Monitor connector for Claude has no view of personal information about individual subscribers. That includes their names, their email addresses and who opened what. What it does report is campaign performance: opens, clicks, bounces and unsubscribes for any sent campaign, along with the content that went out. So you can ask how a newsletter performed and get its opens, but a question about which particular subscribers opened it falls outside what the connector can see.